**When I join my company's Claude Team, there's a "Use your organization only" choice. What happens if I pick it?**

Two migration options appear: "Bring what you can" and "Start fresh." This is the voluntary migration of a personal Claude account, supported on Team and Enterprise plans. "Bring what you can" moves your eligible content into the organization's workspace. Not everything qualifies, and the last screen before you confirm lists what will and won't move.

Once you click "Move now," the move can't be reversed. Your personal account closes and will be deleted, along with anything left in it, per Anthropic's data retention practices. Save anything that won't move before you click that button.